**Q: Which Claude Code metrics cover spend and tokens?**

Two telemetry metrics do, according to the Claude Code ROI guide in the anthropics/claude-code-monitoring-guide repository. `claude_code.cost.usage` reports cost per session in USD and is used for budget tracking and cost analysis. `claude_code.token.usage` reports token consumption by type (input, output and cache), which helps you understand usage patterns and optimize costs. With the data flowing into Prometheus, the guide queries total cost and tokens by type like this:

```promql
sum(claude_code_cost_usage_USD_total)
sum(claude_code_token_usage_tokens_total) by (type)
```